**Copying the image zoom tool from the Claude Cookbook, but my model is on the standard resolution tier. Anything to change?**

Change two constants. The Python zoom tool, which crops and magnifies an image region when Claude asks, is set up for high-resolution-tier models such as claude-fable-5 and claude-sonnet-5:

```python
MAX_EDGE = 2576
MAX_TOKENS = 4784
```

For a standard-tier model, set both to 1568:

```python
MAX_EDGE = 1568
MAX_TOKENS = 1568
```

`MAX_EDGE` is the longest side allowed in pixels, and `MAX_TOKENS` is the most visual tokens an image may cost, at one token per 28×28-pixel patch. They are the default limits of the tool's `resized_size()` function, which sizes both the uploaded image and each magnified crop. The values need to match your model, because the Claude API automatically scales down images over the model's limits.